**Q: My script tried to change the served version of our plugin and got a 503. We have content scanning on, so does this mean the version was rejected by the scan?**

Not by itself. With content scanning enabled for the organization, the Update Plugin endpoint (`POST /v1/organizations/plugins/{plugin_id}`, part of the Plugins API for Claude Enterprise organizations) fails with HTTP 503 when the scan outcome cannot be read at that moment. This 503 is retryable, so have your script send the request again.

An actual rejection looks different: a version that did not pass its scan returns HTTP 400 with `error_code` `scan_failed`, and one still being scanned returns HTTP 409 with `scan_pending`.